# Briefing for a reviewer: how a subagent's claim reaches the main agent

You are about to review a service built on Anthropic's Python orchestration-mode example for the Claude API. A main agent, the orchestrator, calls a `Workflow` tool to run subtasks as parallel subagents. Follow one claim, such as "this test is flaky because of a shared temp file", through three stages.

**Stage one: it is challenged.** Once all first-wave subagents are done, each result gets its own verification prompt, and the prompts travel the same route as ordinary subtasks:

```python
verify_prompts = [
    verify_prompt_for(task, result) for task, result in zip(subtasks, results)
]
verdicts = list(pool.map(run_one, verify_prompts))
```

`run_one` consults a journal of saved results and otherwise launches a subagent. The prompt leans against the claim: attempt a refutation, reproduce it with bash, hunt for contrary evidence, and choose refuted when unsure. The verifier calls `report_findings` with a summary beginning `refuted:` or `confirmed:` and cites the deciding file:line or command output.

**Stage two: it is paired.** The joined text places `[agent 1: task]` and its result immediately before `[verify 1]`, and so on upward. Confirmed and refuted pairs are both kept, so the orchestrator weighs them together.

**Stage three: it is delivered.** `run_workflow` returns `(output, is_error)`, the same contract as the bash handler `handle_bash_block`. The main loop wraps the pair:

```python
{"type": "tool_result", "tool_use_id": block.id,
 "content": output, "is_error": is_error}
```

All results for one response are sent together in a single user message.

Check two risks. Bash executes model-written commands on the host with no sandbox, and fan-out multiplies token usage, with a verification prompt added for each result.